**Where does `--debug` go in an `ant` command?**

*Quick syntax check: I want to debug listing my agents. What does the command look like?*

Put it directly after `ant`, ahead of the resource and action. `--debug` is one of the global flags of the `ant` CLI for the Claude API, and this placement works:

```bash
ant --debug beta:agents list
```

Here `beta:agents` is the resource and `list` is the action. Agents are in beta, which is why the resource carries the `beta:` prefix. The command prints the full HTTP request and response to stderr, including headers and body, with API keys redacted.